After uploading a certificate authority's certificate to her tunnel, a network engineer named Ana wants to confirm that she sent the right file. She hashes the PEM text file on her machine, gets an uppercase string from her tool, and sees that it differs from the value in the API's response.

She is comparing different things. In the Tunnels API of the Claude API, the `BetaTunnelCertificate` object, which describes a CA certificate attached to a tunnel, has a `fingerprint` field. That field is the lowercase hex SHA-256 fingerprint of the certificate's DER encoding. The upload through `ca_certificate_pem` is PEM-encoded, but the fingerprint is computed over DER. Ana should take the SHA-256 of the DER-encoded certificate, write it as lowercase hex, and compare that with `fingerprint`.

The Tunnels API is in research preview, requires the `anthropic-beta: mcp-tunnels-2026-06-22` header, and may change without a deprecation period.